Every outbound call at a ferry operator passes through a gateway whose rules list the headers each route needs. The platform engineer is adding two routes for a timetable assistant: one uploads the company's packaged disruption procedures, and the other defines the agent that uses them. She is about to copy the same preview flag onto both.

Only one route needs it. Creating an agent in Claude Managed Agents uses the beta header value `managed-agents-2026-04-01`. Managing custom skill definitions goes through the Skills API, a separate API that is out of beta and needs no beta header. A custom skill is a reusable resource of workflows and context created by her organization.

Attaching a skill happens in the `skills` array at agent creation, so a request that references a custom `skill_id` there follows the agent route's rule and carries `managed-agents-2026-04-01`.